The `/work/stats` and `/work/{work_id}/stop` paths are the operator-facing calls of self-hosted Claude Managed Agents (beta). Monitoring or operations tooling sends `GET /v1/environments/{environment_id}/work/stats` to read an environment's queue, and `POST /v1/environments/{environment_id}/work/{work_id}/stop` to ask the worker handling a given session to shut it down. Claiming work and keeping it alive belong to the worker helpers, which run that loop so that you don't call those endpoints directly.